Partner-relationship managers who want Claude to generate a Quarterly Business Review, brief them on a partner before a meeting, take a whole-portfolio pulse or triage approvals can find a plugin for these jobs in the Claude marketplace. Its listing gives the scope as customer-admin and says that its skills do the work by orchestrating the EULER MCP. The plugin is named EULER for Partner Managers.